# Scenario: A Session with Sub-Sessions and a Broadcast on the Zoom Video SDK

Consider a Windows app that runs an event, splits off smaller groups and broadcasts to viewers. The method names below come from the Video SDK skill of the partner-built Zoom plugin in `anthropics/knowledge-work-plugins`. Each getter is called on the root `IZoomVideoSDK` object, which the global factory `CreateZoomVideoSDKObj()` returns at Level 0 of the hierarchy.

Roles are handled by a core helper. `getUserHelper()` returns `IZoomVideoSDKUserHelper`, where `makeHost(user)` and `makeManager(user)` assign roles, `changeName(user, name)` renames someone and `removeUser(user)` removes them. An announcement goes out through `IZoomVideoSDKChatHelper` with `sendChatToAll(message)`, or to a single person with `sendChatToUser(user, message)`. Commands travel over `IZoomVideoSDKCmdChannel` by `sendCommandToAll(cmd)` or `sendCommand(user, cmd)`.

The rest of the event relies on the advanced helpers, the Level 1 group for special features. Smaller groups use `getSubSessionHelper()`: `createSubSession(name)` makes one, `getSubSessionList()` lists them, and `joinSubSession(id)` and `leaveSubSession()` enter and exit.

Broadcasting is split over two objects. `getBroadcastStreamingController()` offers `startBroadcast()` and `stopBroadcast()`, while `getBroadcastStreamingViewer()` offers `joinBroadcast(channelId)`. A feed coming into the session uses `getIncomingLiveStreamHelper()`, with `bindIncomingLiveStream(streamKeyId)`, `startIncomingLiveStream(streamKeyId)` and `unbindIncomingLiveStream(streamKeyId)`.

Three more advanced helpers are available if the app needs them. `getRealTimeMediaStreamsHelper()` returns `IZoomVideoSDKRTMSHelper*`, which has `startRealTimeMediaStream()` and `stopRealTimeMediaStream()`. `getCRCHelper()` provides `callCRCDevice(address, protocol)`, and `getNetworkConnectionHelper()` provides `getNetworkType()`.